**How metrics are declared in the hillclimb/v2 report schema**

The hillclimb eval report for Claude API projects is built in two stages. An adapter reads a run directory and produces `state.json`, and a renderer turns that file into `report.html`. In the `hillclimb/v2` schema, the required top-level `metrics` array says what every example is graded on, with one `Metric` object per criterion:

```ts
{
  id:     string,
  label?: string,
  kind:   "binary" | "float" | "judge",
  scale?: number,
  better?: "higher" | "lower",
}
```

The `id` is required and does structural work: it is the key under which that criterion's values sit in `scores{}`.

The `kind` decides how results are displayed. A `"binary"` metric appears as a percentage with its count, in the form % (n/N). A `"float"` metric is summarized as mean±sd. A `"judge"` metric is a float score accompanied by an `explanation` for each rep, a rep being one repeated run of a case.

The `scale` is the upper bound of the raw score range. Left out, it is 1 for binary metrics and 10 for both float and judge metrics. Any other range, 5 or 100 for example, has to be stated explicitly.

Two fields affect presentation. The `label` falls back to the `id` and should stay within 14 characters, since the legend is narrow and cuts longer text with an ellipsis. The `better` field, `"higher"` unless set to `"lower"`, controls how deltas are coloured.